**Q: I added an MCP server to my Claude Agent SDK app and it won't connect. What usually goes wrong?**

An MCP (Model Context Protocol) server can fail to connect for various reasons. Start with these three:

- The server process isn't installed. For an `npx` command, verify that the package exists and that Node.js is in your PATH.
- The credentials are invalid. Check that the required tokens and credentials are set.
- A remote server is unreachable. For HTTP or SSE servers, check that the URL is reachable and that firewalls allow the connection.

To see which server is affected, read the `system` message with subtype `init` that Claude Code emits at the start of each query. It includes each server's connection status.